**Q: Tested our new Claude Tag AWS role from a DM and got 403 `request blocked: federated connections work only in agent sessions`. What's the right way to retest?**

Move out of the direct message, which is a personal session. Start a new thread in a Slack channel where the AWS role connection applies, add `sts.amazonaws.com` to the connection's **Allowed hosts**, and ask `@Claude` to run this and report the status code:

```text
curl -sS -o /tmp/resp.txt -w '%{http_code}' 'https://sts.amazonaws.com/?Action=GetCallerIdentity&Version=2011-06-15'
```

A 200 means the sign-in worked. Remove `sts.amazonaws.com` afterward: while it's listed, Claude can send any STS request signed with the role's credentials, and if the role may assume another role, the returned credentials are readable in Claude's sandbox. A bundle created in the connect dialog applies nowhere until you choose places for it.